# Decision guide: what to expect when leaving a 5-series model for Claude Sonnet 5.6

Three starting models share a main change: on Claude Sonnet 5.6, thinking (the reasoning the model does before it answers) can't be disabled. The other differences depend on where you start.

**You run Claude Sonnet 5.5 (`claude-sonnet-5-5`).** Besides losing the ability to turn thinking off, expect edits to earlier conversation turns to return errors by default. Effort, the request parameter that controls how much the model thinks, has a default of `medium` in place of `high`. The price per token stays the same. Other starting models need more steps than this one.

**You run Claude Sonnet 5 (`claude-sonnet-5`).** Plan for three breaking changes: thinking can't be disabled, edits to earlier turns return errors, and forced tool use returns errors. Forced tool use means a tool choice of `any` or `tool`. The default effort falls from `high` to `medium` here too, and input and output prices are unchanged.

**You run Claude Haiku 5.5 (`claude-haiku-5-5`).** The biggest changes match those for Claude Sonnet 5: no disabling thinking, and errors for forced tool use and for edited earlier turns. Cost is where this path differs, because Claude Sonnet 5.6 has a higher price per token than Claude Haiku 5.5.

To see which of these changes touch your own project, ask Claude for a report that leaves the files alone:

```text
/claude-api list what breaks moving to claude-sonnet-5-6. Don’t edit code.
```

All of this guidance concerns Messages API code. Teams that use Claude Managed Agents follow separate steps for moving an agent to a new model.